An encrypted document opened in Word or Excel for the web is blocked for Claude once the organization blocks even one Microsoft Purview label, since Office for the web gives Claude no way to read the label. The desktop app is the place to open it. Under the same condition, Claude for Excel, PowerPoint, and Word accepts neither encrypted files nor Office 97-2003 files as attachments. These restrictions come with sensitivity label blocking, an Enterprise plan feature.